A tool for novelists loads an entire book series so the author can ask continuity questions. Its size check assumes 750,000 words fit in a million tokens, a rule carried over from an older integration. After switching to Claude Opus 5.5, the developer finds a 700,000-word saga passes the check yet looks too large.

The ratio changed with the tokenizer, the component that splits text into tokens. On the current tokenizer, introduced with Claude Opus 4.7, 1M tokens is roughly 555k words or 2.5M Unicode characters. Models before Opus 4.7 fit about 750k words in 1M tokens.

Claude Opus 5.5 (`claude-opus-5-5`) has a 1M-token context window, so the check should use about 555k words, or 2.5M characters, as its rough ceiling. By that estimate the 700,000-word saga has to be trimmed or split.